**Three exports for a month-end close with Zoho Books offline**

A Profit and Loss report, an Account Transactions report and a bank statement make up the set of files an owner is asked for when Claude has no working Zoho Books connector. The Account Transactions report should include all accounts and cover the month being closed. This three-export request is the graceful-degradation path written into the Zoho Books reference of month-end-prep, a skill in Anthropic's small-business plugin.